**Case study: the continuation job that forgot its reasoning**

A publisher uses the Message Batches API to continue long editing conversations on Claude Sonnet 5.5. To shorten each item, a preprocessing script summarizes everything except the last six turns and resends those six untouched. No item has ever failed on the preserved-thinking check, which requires that the history before a `thinking` block match the history that produced it.

**What is going wrong.** The script performs keep-tail compaction. The thinking in the six surviving turns was generated while the full conversation was present, so it no longer matches once a summary stands in for the older turns. Without the `compact-2026-09-04` beta (on-demand compaction), this scheme has no append-only form on the client.

**Why nobody was told.** The job leaves the enforcement field, which takes `drop_block` or `error`, unset. In that state the Message Batches API fails no item on this check. The mismatched blocks are dropped or, on some models, can be let through, and no diagnosis header is sent. An item fails only when `"error"` is set explicitly.

**Replacements the team compared.**

- *Server-side compaction or context editing*, provided the product can use them. The API checks the conversation as the client sent it, so its own threshold compaction and context editing are not treated as edits.
- *Simple compaction*, where each item contains the summary and the new turn and replays nothing earlier.

The team picked simple compaction and set `"error"` on a small test batch, so that any remaining mismatch would surface as a failed item.